A short classification job and a hard debugging problem may call for different amounts of thought from the same model. With Claude Opus 5.5, a legacy model on Claude Platform, removing thinking from the easy job isn't possible, since the model's adaptive thinking can't be disabled. In that mode the model chooses how much to think, and the developer influences the choice. The setting that makes Claude Opus 5.5 think more or less deeply is the effort parameter.